**When I join tables, I only need to prefix a column with its alias after the database complains that it's ambiguous, right?**

The `sql-queries` skill in Anthropic's Data Analyst plugin (anthropics/knowledge-work-plugins) sets a stricter rule for Claude: always qualify column names with a table alias in JOINs. An alias is a short name given to a table within a query. The skill's CTE example does this with `u` and `e`:

```sql
SELECT
    u.user_id,
    u.plan_type,
    COUNT(DISTINCT e.session_id) as session_count,
    SUM(e.revenue) as total_revenue
FROM base_users u
LEFT JOIN events e ON u.user_id = e.user_id
GROUP BY u.user_id, u.plan_type
```

Both `base_users` and `events` have a `user_id` column, and the prefix shows which one is meant. Every other column carries its alias too, which is how the skill prevents ambiguous column errors.